A live trivia host app needs hints on screen within moments, so its requests use fast mode by carrying `speed: "fast"`. The developer added a backup model for declined hints. The handoff starts as expected, but the second attempt fails and players see nothing.

The handoff is client-side fallback, beta SDK middleware for the Messages API. After a refusal it sends the original request to the next model in the list, and that retry keeps `speed: "fast"`. If the fallback model lacks fast mode, the retry can fail.

The developer should check each model in the fallback list for fast mode support. When one lacks it, `speed: "fast"` has to be removed from the retry. The middleware carries the setting over by default, so a list that works for ordinary requests still needs this check for fast mode requests.